After Claude analyzed her gene expression data, developmental biologist Mei had dozens of enriched genes and a grant proposal to shape. She suspected that many were old news, and she did not want to build a project on something already published many times.

Literature validation is the follow-up that fits. Claude can search PubMed to distinguish findings that are well documented in the literature from novel discoveries, which helps identify the most promising avenues for further research.

With Claude connected to PubMed, Mei continues the same conversation, names a focus, and asks what is expected and what is new. Claude Academy's example does this for the extracellular matrix (ECM) in pediatric liver. It asks for citations on well-understood matrix proteins versus ECM components with no currently known function in developmental or pediatric liver.